**Is there a way to let my Claude agent pick up more tools as a conversation goes on without giving up cache hits?**

Yes: use `defer_loading` together with prompt caching in the Claude API. Split your tools into two groups. A small set that should always be available loads normally and gets cached, with `"cache_control": {"type": "ephemeral"}` marking the end of the cached tool prefix. The rest are marked with `defer_loading`, which keeps them out of the system-prompt prefix.

The model then discovers deferred tools through tool search as it needs them, and each definition arrives as a `tool_reference` block appended to the conversation history. Because the prefix never changes, you keep the same cache hit across every turn, even as more tools come into use.